**"Quality not checked": when exactly does a diff get this label?**

It applies when two things are true together in a measured latency search on a Claude API workload, meaning a search that weighs many changes against each other on an eval. First, the change has a status of kept, dropped or can't tell in the options table. Second, the change has not yet met the eval. For example, a lever marked "can't tell" that has not been through the eval carries *quality not checked*, and so does one marked "kept". After the change meets the eval, the tag becomes *measured* for any of those three statuses. A change with the fourth status, "not tried", never gets this label, because its tag is *proposed*.